To confirm that uploads, approvals, charts and persistence all work, attach `sample_data/sales.csv`, request a summary, and look for a file card followed by Allow/Deny buttons on the first `bash` call. Deny it with a note so the opus agent can be seen adapting, and approve the following one. Next, the prompt "Chart revenue by month." is expected to produce an inline `show_chart` card. Finally, a page reload partway through should return the transcript, resolved gates and sidebar title. These are steps 6 to 8 of the assistant-ui × Claude Managed Agents quickstart's setup checklist.